`stop_sequences=["END", "STOP"]` gives the Claude Messages API two custom strings, and generation ends when Claude emits either of them. The response then carries the stop reason `"stop_sequence"`, and its `stop_sequence` field names the string that fired. In the Python SDK, the request and the check look like this:

```python
client = anthropic.Anthropic()
response = client.messages.create(
    model="claude-opus-5-6",
    max_tokens=1024,
    stop_sequences=["END", "STOP"],
    messages=[{"role": "user", "content": "Generate text until you say END"}],
)

if response.stop_reason == "stop_sequence":
    print(f"Stopped at sequence: {response.stop_sequence}")
```